A help desk technician at a logistics firm on Claude's Enterprise plan gets a ticket: one dispatcher can't get Claude to retain context between conversations, though the colleague beside her can. The feature in question is Claude's memory, and two conditions decide whether a member can use it.

First, members of Team and Enterprise plans can turn memory on or off for themselves unless it is turned off for their organization. Second, on Enterprise plans only, a member whose role is set to Custom also needs memory in one of their custom roles. Since the colleague has memory, the technician checks the dispatcher's role next. With both conditions met, she controls it through **Generate memory from chats** in Settings > Your Claude (Settings > Memory in the older layout).